**Is there a deadline for moving Claude API calls out of limited sandboxes?**

*Our Managed Agents sandbox script calls the Messages API with a key from our company's second Claude organization. It works today. How long do we have?*

Plan to move it before December 14, 2026. In Claude Managed Agents (beta), the Claude API rejects some calls made from cloud sandboxes with `limited` networking, but it still accepts many of them before that date. Your case, a Messages API call with a key from a second organization that your company owns, is among those accepted until then. Once the restriction applies, that call fails with a 403 error. Note that "many" is not "all", so December 14, 2026 isn't a grace period for every restricted call.